Connecting a request and a portfolio item can start from either side, since both `link_request_to_portfolio_item` and `link_portfolio_item_to_request` exist as tools. A third tool, `link_portfolio_item_to_integration`, is named for tying an item to an integration, and a fourth, `promote_request_to_portfolio_item`, is named for promoting a request to a portfolio item. All four belong to the Dragonboat plugin in the Claude marketplace.